**Q: My main config file points to other config files, and I only learn their names by reading it. Can my Claude Code FileChanged hook start watching those too?**

Yes. A FileChanged hook, which runs when a watched file changes on disk, can return `watchPaths` in its JSON output. The value is an array of absolute paths, meant for scripts that discover more files to watch from the file that changed. Each returned array replaces the current dynamic watch list instead of adding to it, so include every dynamic path you still want. Files named in your `matcher` configuration stay watched whatever `watchPaths` contains. The matcher also filters which hook groups run, so omit it on the group that handles the discovered paths.